Encryption for privacy and authentication that follows security best practices apply to all communication passing between Claude and Trello, according to the marketplace entry for the Trello connector. Its exact wording is: "All communication between Claude and Trello is encrypted for privacy and authenticated using security best practices." That sentence is the claim of the Trello listing in the Claude marketplace, published at claude.com/marketplace/plugins/trello.